# Design Note: Auto-Update of a Constrained Plugin Dependency in Claude Code

**Scope.** This note covers what Claude Code does when it updates a plugin that other installed plugins depend on with version constraints. A constraint is a semantic-version range, such as `^2.0`, declared in a plugin's `.claude-plugin/plugin.json`. Tag-based resolution applies only to git-backed dependencies.

**Base rule.** All installed plugins' ranges count together. When the dependency is installed or updated from tags, Claude Code looks up the highest tag that satisfies all of them. With `^2.0` from one plugin and `>=2.1` from another, the acceptable versions are those in `2.x` at `2.1.0` or above.

**Outcomes when no tag can be chosen.**

| Situation | What auto-update does |
| :- | :- |
| The ranges have no overlap | It leaves the dependency at the version it already has. The **Errors** tab in `/plugin` shows an entry that names the constraining plugin. |
| The ranges overlap, but no tag lies in the shared range | It falls back to the marketplace's current copy. |
| Same as above, and that copy's `version` is outside any installed plugin's range | It skips the update. |

The fallback in the second row is conditional. A single installed plugin whose range excludes the marketplace copy's `version` is enough for the update to be skipped.

**Lifetime of a constraint.** Ranges come from installed plugins. Once a user uninstalls the last plugin that constrains the dependency, no range applies any longer, and at the next update the dependency resumes tracking its marketplace entry.